# Planning memo: what drives the cost of an orchestrated Claude request

To: teams adopting Anthropic's Python orchestration mode example, in which `claude-opus-5-6` hands subtasks to parallel subagents through a `Workflow` tool.

**Count two prompts per accepted subtask.** Every result is checked by its own verifier agent, so eight accepted subtasks mean eight subtask prompts and eight verification prompts. One pool serves both waves, and verification begins only once the last subtask result has arrived.

```python
with concurrent.futures.ThreadPoolExecutor(max_workers=MAX_CONCURRENT) as pool:
    results = list(pool.map(run_one, subtasks))
    verify_prompts = [
        verify_prompt_for(task, result) for task, result in zip(subtasks, results)
    ]
    verdicts = list(pool.map(run_one, verify_prompts))
```

`MAX_CONCURRENT` is 10. It limits how many agents run at the same time, not how many run in total, and the PHP port runs sequentially and ignores it.

**The queue cap applies per call.** Only `all_subtasks[:MAX_TOTAL_SUBTASKS]` runs. The tool result is still a success, and it opens with a note that counts the skipped subtasks and asks for a follow-up Workflow call. The overflow may therefore be paid for later. A production harness would typically add a hard cap on subagents for the whole session.

**Reruns can be cheaper.** `run_one` wraps both kinds of agent in `journaled(prompt, lambda: run_subagent(model, prompt))`, which returns a stored result for an identical prompt. An exception is replaced by the text `(subagent failed: <type>: <error>)`, so the finished work of the other agents survives.

**Turning the mode off does not lower effort.** The main loop always calls `client.messages.stream(...)` with `output_config={"effort": EFFORT}` (`xhigh`), `max_tokens=64000`, `tools=[WORKFLOW_TOOL, BASH_TOOL]` and `timeout=REQUEST_TIMEOUT_SECONDS`, then reads `stream.get_final_message()`. With the mode off, the Workflow tool remains available on a per-request opt-in basis.